# Exercises: choosing the next step after a plugin scan

Each case describes a plugin version read through the Claude Platform Plugins API. `status` and `reason` are fields of its `content_scan` object.

**1.** The scan is `completed` with `fail`. What are the options?

*Answer.* `reason` states the main concern. Either change the files and store a new version, or accept the concern by allowing the failed scan in claude.ai.

**2.** Version A is `errored` with `scan_did_not_finish`, and version B is `errored` with `scan_unavailable`. Are they handled alike?

*Answer.* No. A's scan did not finish, or its result is no longer available, so it needs a new scan. B's scan could not run, or its result is unavailable at the moment. Check the unavailable result before doing anything else, starting by reading B again after a few minutes.

**3.** The scan is `errored` and `reason` is `null`. Can a new scan be obtained now?

*Answer.* Not while the compliance configuration that prevented it, such as customer-managed encryption keys or zero data retention, remains in place. A newly stored version goes unscanned and reads `content_scan: null`. A new scan becomes possible once the configuration is gone.

**4.** During release pipeline setup the wanted version is blocked. No other stored version has that content, the plugin is not pinned, and the scan does not withhold its served version. What now?

*Answer.* The cases are tried in order. The first, checking another stored version with the wanted content, does not apply. The second does: complete the setup with the served version, then upload the new version through the steps for each new build. Only otherwise would you upload a new version and check its scan, and contact support if it got the same result with nothing more to change in the files.